Anika, a translator, keeps her client manuscripts in a folder on her laptop. She opens claude.ai in a browser, selects Cowork, and looks for a way to point Claude at that folder, but the picker only reads **Project** and lists her projects.

Working in a folder on her computer with Claude Cowork requires Claude Desktop. On her account, where Chat and Cowork are separate options, the steps are:

1. In Claude Desktop, select **Cowork** in the message box.
2. Click **Project or folder** below the message box.
3. Select a folder from the list, or click **Add folder** at the end of the menu to browse for one.

Once there, Claude can ask to permanently delete files. Clicking **Allow** covers the whole folder for the rest of the session, and deleted files can't be restored.